New Claude models and features appear on Amazon Bedrock according to the Amazon Bedrock release schedule. Teams that would rather track the Claude API closely, usually getting a release the day it ships and reaching a wider set of betas, can migrate to Claude Platform on AWS. There, betas are requested with the `anthropic-beta` header. Same-day availability is typical rather than guaranteed, and the platform's documented feature limitations restrict both the release timing and the betas on offer.